Callum, an amateur astronomer, asked Claude to work on an observation log attached to a message in his Outlook.com inbox. Afterward he found a copy of the file on the computer where Claude was running, although he understood that the link to his mailbox kept no files.

Both things are true of Claude's Microsoft 365 connector with a personal Microsoft account (Free, Pro, Max, and Ultra plans). The connector retrieves data on demand and doesn't cache file content. Separately, for some files and email attachments, Claude can request the original through the connector and save a copy outside Microsoft 365, either in the cloud environment or on the computer where Claude is running.

Saving originals is rolling out gradually and isn't available to everyone, so a friend trying the same request may not get a copy.